The whiteboard at a language-exam grading startup says "move Claude spend to AWS," followed by five sticky notes in no particular order. The grader currently runs on the first-party Claude API.

The destination is Claude Platform on AWS, which Anthropic operates and AWS Marketplace bills. An existing organization can't be converted, so the work is a cutover to a new one, in this order:

1. Create the new organization by signing up in the AWS Console.
2. Recreate access and configuration: make new workspaces and switch to Claude Platform on AWS authentication.
3. Update the integration: base URL, authentication method and the `anthropic-workspace-id` header on inference and resource requests.
4. Shift traffic on the team's own schedule, since both organizations can serve requests in parallel.

One sticky note mentions the staff's Claude Enterprise (claude.ai) organization. It comes off the board, because those organizations behave differently from this migration path.